Three engineers maintain the prompts of a podcast-notes service, and each labels transcripts differently: one uses `<t>`, another `<stuff>`, the third `<transcript_text>`. Episodes with several transcripts are pasted in as a flat run of text.

Two practices apply when structuring prompts with XML tags for current Claude models (Claude 4.6 and later models and Claude Haiku 4.5). Use consistent, descriptive tag names across your prompts, and nest tags when the content has a natural hierarchy. A collection of documents is such a hierarchy: all of them go inside `<documents>`, and each sits in its own `<document index="n">`.

```xml
<documents>
  <document index="1">{{INTERVIEW_TRANSCRIPT}}</document>
  <document index="2">{{LISTENER_QA_TRANSCRIPT}}</document>
</documents>
```

The team adopts these names in every prompt. Clear tags help Claude parse a complex prompt unambiguously, and the nesting shows that both transcripts belong to one set.